An operations engineer at an online bookstore gets the administrative chores for the company's Pushwoosh account: a new app to register, a token for a developer, a teammate who needs access, and links to the payment and storefront services. He wonders whether an AI client can handle these along with the campaign work.

Pushwoosh ManyMoney, a plugin in the Claude marketplace that connects an AI client to a Pushwoosh project, goes beyond messaging. It also manages apps, API tokens, access and integrations. The integrations its listing names as examples are Stripe, Meta, Segment and Shopify. Tools such as `create_application`, `create_api_token`, `create_account_invite` and `connect_stripe_integration` appear in its tool list. The listing states that every action runs under the user's own Pushwoosh permissions.